Enum case handling in v1 of the Claude API PHP SDK (API version `2026-10-21`) means that a case passed to `with()` or a setter is kept as its value. Its reach is narrow. The JSON that the SDK sends to the Claude API is the same as before, and objects that the SDK builds from a response do not change. The code to review is code that sets a property with a case, reads it back, and compares it with that case, because that comparison is now false without any exception.

```php
$tool = CodeExecutionTool20250825::with(allowedCallers: [AllowedCaller::DIRECT]);
in_array(AllowedCaller::DIRECT->value, $tool->allowedCallers, true);
```